**Fakechat prerequisites**

Fakechat, the localhost demo channel for Claude Code, has these requirements. Claude Code must be installed and authenticated with a claude.ai account or a Claude Console API key. Bun must be installed too, since the pre-built channel plugins are Bun scripts; confirm it with:

```bash
bun --version
```

In a Team, Enterprise, or managed Console organization, an admin also has to enable channels in managed settings. Channels are in research preview and are not available on Amazon Bedrock, Google Cloud's Agent Platform, or Microsoft Foundry.